To see how much a client spent through Ramp in a given month, with a given merchant, or by department, person or GL (general ledger) account, an accounting firm can ask Claude for exact totals. Amounts in different currencies are never mixed together in those figures. The plugin that supplies them is NumbersGame Ramp, a read-only Claude marketplace plugin for reading Ramp spend next to QuickBooks Online or Xero books.